HLE, short for Humanity's Last Exam, showed modest savings when a single Claude Opus 5.5 agent on the Claude API received a time-matters sentence and an elapsed-time clock: 14% less time and 9% lower cost on the typical question. The effect on score depended on the grader. Claude Opus 5, the main judge, found no clear change, at 0.9 points lower with a 95% interval from 2.5 lower to 0.7 higher. Claude Opus 4.6, used as a second grader, put the score 1.9 points lower.